**What a bypass rule costs**

A translation agency would rather its decrypting gateway see as few secrets as possible from the servers that expose its glossary tool to Claude Enterprise. The sysadmin proposes a bypass rule and asks what the agency gives up in return.

For an MCP tunnel behind a TLS-intercepting forward proxy, this choice is called exempting the tunnel client. The gain is that the connect token stays hidden, and the proxy sees only the setup component's requests and its setup token.

There are two costs. First, the exemption has to cover two hostnames, so the rule is more than a single entry. Second, the exempt connections carry no Tenant Restrictions header. Tenant Restrictions, a network-level access control, therefore don't apply to them. The other option, inspecting all connections, lets the forward proxy read both tokens and suits only a proxy trusted with both.